**Q: Our product runs on Anthropic's API and is meant for a particular group of young students. How are we supposed to keep people outside that audience from getting in?**

The measure Anthropic suggests for this is an age verification system. In its guidelines for organizations that let minors directly interact with products incorporating its API(s), Anthropic lists age verification systems as a way to ensure that only intended users can access the product. It appears as one example among several possible safety measures, next to content moderation and filtering, monitoring and reporting mechanisms, and educational resources. Your organization is expected to tailor such features to its own use case, since it best understands how its users interact with the product.